**Verifying that a skill update works**

A new version of a custom skill for Claude should be checked with a prompt that exercises the capability just added. For a financial skill that gained healthcare benchmarks, a suitable prompt gives a healthcare company's income statement, balance sheet and market data, and asks for key ratios with healthcare-specific analysis. The Claude Cookbook's Python notebook sends such a prompt against the unchanged skill ID and displays only the `text` content blocks of the reply, using its own `test_skill` helper.

```python
response = test_skill(client, financial_skill_id, healthcare_test_prompt, MODEL)
for content in response.content:
    if content.type == "text":
        text = content.text
        print(text)
```